Two questions come up once several self-hosted Claude Managed Agents deployments use single sign-on or a model gateway. First, how does deployment B turn away a sign-on token that was issued for deployment A? List `audiences` entries in B that no other deployment lists, and do likewise for A. Second, how does the model gateway know which deployment sent a model call? Set a header, for example `x-tenant-id`, to a value unique to each deployment, under `inference.headers`.